**I'm going through the Subtext connector before we add it to Claude. What privacy tools does it expose to the agent?**

Subtext, the session replay connector for agents in the Claude marketplace, lists nine tools with the `privacy-` prefix. Five have general names: `privacy-create`, `privacy-delete`, `privacy-list`, `privacy-promote` and `privacy-propose`. Two have `url` in the name: `privacy-url-list` and `privacy-url-create`. The last two have `network` in the name: `privacy-network-list` and `privacy-network-create`. Subtext's listing describes its privacy offering as precision tools for agents to mask or exclude sensitive fields, plus DLP (data loss prevention) scanning tools over MCP, the Model Context Protocol.